Two analysts schedule nightly `claude -p` jobs, one on a personal laptop and one on a university cluster. On the same morning, both found a `Claude Code could not save` error on stderr, with different reasons given.

The laptop's message said `the disk is full (ENOSPC)`. For this Claude Code error, the fix is to free up space before the next run on the disk that holds the output file or the path named in the message, such as `/Users/you/.claude`.

The cluster's message said `your disk quota is used up (EDQUOT)`, which refers to the account's disk allowance. That analyst has two options before the next run: free up space, or ask for a larger quota. She cleared old result files and emailed the cluster administrator to request more room.